An analyst at an insurance-software vendor creates an agent from an internal web dashboard. Later she calls the same server from another client application, signed in with the same Microsoft work account, and her agent is missing from the list.

The cause is how Microsoft Entra ID identifies people. It gives a person a different `sub` claim in each client application. With the default settings, a self-hosted Claude Managed Agents server would therefore record one person as several creators. That matters because a caller with the `developer` or `user` role sees only what that caller created.

To prevent this, set the subject claim in the Entra ID issuer entry, the block under `auth.issuers` in the server's settings file:

```yaml
subject_claim: oid
```

With `subject_claim: oid`, the server takes the person's identity from the `oid` claim in place of `sub`.